Opus 5.5 is the Claude model that Claude Academy recommends over Sonnet for complex inherited financial models with cross-sheet dependencies, where changing one assumption can cascade through four tabs. The deeper reasoning of Opus 5.5 leads to fewer formula errors, better pattern recognition, and polished output files with working formulas, formatting and annotations intact. The tradeoff is extra time per response. Sonnet handles simple spreadsheets well.